A brand strategist naming a new AI product is collecting examples of companies whose names express what they believe, along with what their leaders say about customer loyalty.

Lovable, the startup that turns plain-language descriptions into apps, offers both in Anthropic's case study on the company. On loyalty, CEO Anton Osika said: "Something that I think is very, very rare in AI is a trusted brand that people love and keep coming back to." He added: "To have that trusted brand, that's not something that you magically achieve."

The name traces to another of his views. "Fundamentally, I think software should be about human emotions and the way to create products that really delight," Osika said, and the case study identifies that belief as where the name Lovable comes from.